`agent_toolset_20260401` is the type name of the pre-built agent toolset in Claude Managed Agents (beta). It lets an agent write code, read files, search the web and more. You enable it by adding an entry with that type to the agent's `tools` list, shown here as a Python SDK argument:

```python
tools=[
    {"type": "agent_toolset_20260401"},
]
```